A support engineer has written his whole Confluence integration against the newer API, and now he needs to look up articles by keyword. He goes through the `/api/v2/` routes and finds nothing that does it. That is expected: the confluence plugin's API reference in Anthropic's claude-tag-plugins repository states that the Confluence Cloud v2 REST API has no search endpoint and says to use v1.

The v1 API lives under `/rest/api/`, on the same `/wiki` root, and its searches take a query written in CQL (Confluence Query Language). There are three endpoints:

```
GET /rest/api/content/search   # content
GET /rest/api/search           # everything: content, spaces and users
GET /rest/api/search/user      # users
```

Because he wants help articles, `/rest/api/content/search` fits. His page reads and writes can stay on v2 while searching goes through v1.